A developer writing error handling for a key-testing tool has one branch for every rejected request. She wants to know whether any error specific to this call deserves its own branch, and where in the response she would spot it.

For the Claude API's Validate External Key endpoint (`POST /v1/organizations/external_keys/{external_key_id}/validate`, beta organization API), one specific error code is listed: `sandbox_egress_restricted`, returned with HTTP status 403. The code appears as the value of `error.details.error_code` in the response body, so on a 403 her tool should read that nested field and compare it with `sandbox_egress_restricted`. Her general branch is still needed, because any Claude API method can also return the general HTTP errors. This 403 error is separate from a validation result, in which `status` is `failure` and `error` is a plain message string.